An AWS administrator has been asked to write the IAM policy for a new Claude apps gateway that sends inference through Amazon Bedrock. His draft lists only the foundation models as resources, and he isn't sure that this is enough.

It isn't. For a Bedrock upstream (an entry with `provider: bedrock` in `gateway.yaml`), the gateway's AWS principal needs `bedrock:InvokeModel` and `bedrock:InvokeModelWithResponseStream` on both the inference-profile ARNs and the underlying foundation-model ARNs. For the built-in model catalog in US regions, the two resources are:

```text
arn:aws:bedrock:<region>:<account>:inference-profile/us.anthropic.*
arn:aws:bedrock:*::foundation-model/anthropic.*
```

He fills in his own region and account in the first ARN. The same principal should also get `bedrock:CountTokens` on the foundation-model ARNs; without it, the gateway or Claude Code can send a billed model request to get a token count.